**`metadata`: recording the location of a session's input data**

A session's `metadata` field (`Metadata` in the C# and Go SDKs) is where a developer notes the location of input data in Claude Managed Agents, which is in beta. Typical values are an S3 path or a commit SHA. The field holds references that point to data stored somewhere else. It has this job because Anthropic mounts neither files nor GitHub repositories into self-hosted sandboxes, the sandboxes that a developer runs on their own infrastructure. The developer's spawn script or `--on-work` handler later reads the references and stages the files.